**We're planning to rotate the signing secret on our Claude organization webhook. I figured the old secret keeps working for a while and that I can look up the new one later. Correct?**

Both assumptions are mistaken. In the Claude API's beta Organization endpoints, this call replaces an organization webhook endpoint's signing secret:

```
POST /v1/organizations/webhooks/{webhook_endpoint_id}/regenerate_signing_secret
```

The old secret stops working immediately, so there is no overlap period in which both secrets are valid. The new secret is returned only in the response to this request, which means you have to capture it from that response. Plan the rotation around those two points: save the new value as soon as it arrives, and be ready to switch to it right away.